**Q: We're looking at Claude Models on Google Cloud (Anthropic managed). Since it's on Google Cloud, I assume Google's retention rules govern our prompts?**

That assumption doesn't hold for this offering. On Claude Models on Google Cloud (Anthropic managed), the data processor is Anthropic, and your data falls under the same data retention policy as the first-party Claude API at `api.anthropic.com`.

The qualifier in parentheses decides the answer. A separate offering, Claude Models on Google Cloud (Google managed), has the cloud provider as data processor, and Google's data retention and compliance policies are the ones to read there. Check which of the two you are using: for the Anthropic managed one, use Anthropic's Claude API retention policy.